**No model discovery behind an identity-provider proxy**

Claude Desktop on 3P (2.7032.0 or later) performs no model discovery when users sign in with an identity provider and reach Amazon Bedrock through the organization's proxy. The administrator therefore writes out each model ID in the configuration, for example as `["us.anthropic.claude-sonnet-5"]`. The key that holds this list under identity provider sign-in is `inferenceModels`.